**Where does Claude Science run the code? On my machine?**

By default, no. In Claude Science, Claude runs code in the cloud unless you use your own compute. Your own compute can be your computer, or a server, lab machine, or cluster that you connect.

With a connected server, lab machine, or cluster, code can use files where they are. Your chat still saves what Claude reads or copies from that machine, what the code prints, and figures and previews of new files.